**What should I use in Windsor.ai for Shopping Feeds when a question takes several steps and touches more than one platform?**

Use `shopping-analyst`, which the Windsor.ai for Shopping Feeds plugin for Claude describes as a shopping feeds analyst for Windsor.ai, intended for multi-step work. Its scope spans Google Merchant Center, Google Ads, Meta Ads, Microsoft Ads (Bing Ads), Google Analytics 4, Google Search Console, Shopify and WooCommerce. That is the same set of eight sources that the plugin puts on its one server, whereas each of the plugin's skills, such as `google-ads` or `microsoft-ads`, is dedicated to a single platform.